The audit log of a customer-managed key used with Enterprise Frontier Safeguards (beta) on Claude Platform should show one identity besides your own team: the one named on the setup page for your key's service. In AWS CloudTrail, that identity has `userIdentity.accountId` `915198916910`, and its `userIdentity.principalId` ends in `:anthropic-cmek`. If another caller appears, contact your Anthropic account team.